Agent skills, according to Anthropic's "A guide to the anatomy of effective commerce agents," offer per-domain modularity and context control similar to subagents without the handoff tax. Skill instructions load into the main agent, which already holds the entire history. Anthropic reported that in its comparisons across several enterprise deployments, a single agent with skills consistently outperformed both the one-prompt-for-everything design and the subagent design on quality, often at lower cost and latency per task.